Not every Claude user sees the same text on reaching the five-hour usage limit. A paid user who has access to usage credits and has turned them on in Usage settings is told when the limit resets and that use is continuing on credits. The wording in that case is "5-hour limit resets [time] - continuing with usage credits." For members without access to usage credits, this message does not appear.